**Why can't I just pass my key as a flag to `ant` anymore? It was so convenient.**

*A nightly job runs `ant --api-key "$KEY" models list`, and it died right after I installed 2.0.0.*

A value typed on the command line shows up in shell history and in process listings, so version 2.0.0 of `ant`, the Claude Platform CLI, stopped taking credentials that way. Both `--api-key` and `--auth-token` are gone, and a command that still includes one halts with `flag provided but not defined`. The two flags had been printing a deprecation warning since v1.27.0. For your job, export the key first and drop the flag:

```bash
export ANTHROPIC_API_KEY="$KEY"
ant models list
```